Where did each company make its first serious bet, what was required to move from pilots into production, and which bets come next? Those three questions set the scope of a conversation at Code with Claude among leaders from NTT, Mizuho and Mercari, who compared AI-native building across telecommunications, banking and consumer commerce. The session carried the title "Building AI-native across industries with NTT, Mizuho and Mercari".